To receive partial output while it streams in a TypeScript Agent SDK application, set `includePartialMessages` to true. Messages whose `type` equals `"stream_event"` then appear in the stream from `query()`, each wrapping a raw Anthropic SDK stream event (`BetaRawMessageStreamEvent`) in a field called `event`. The type that describes them is `SDKPartialAssistantMessage`, and none arrive unless that option is turned on.

```typescript
import { query } from "@anthropic-ai/claude-agent-sdk";

for await (const message of query({
  prompt: "Hello",
  options: { includePartialMessages: true },
})) {
  if (message.type === "stream_event") {
    console.log(message.event);
  }
}
```